Writing a runbook for clients, a freelance cloud engineer needs a first step that works whether the client is a bakery chain with an Anthropic login, a drone-survey firm that signs in through Google Cloud, or a newcomer with nothing set up.

All of them need Anthropic's Verification Portal, where cloud accounts are linked, and there are three ways in:

1. **Standard sign-in:** Sign in at https://portal.anthropic.com. This suits the bakery chain.
2. **Console access through a cloud:** If you sign in to the Claude Console through AWS or Google Cloud, click **Open Verification Portal** on the Console's Grants or Programs page (https://platform.claude.com/settings/grants) instead. The drone-survey firm takes this route.
3. **No Anthropic organization:** Create a free account in the portal and select **Company or organization**.

The runbook should then have the client confirm the organization, because a linked account can't be moved to another one without Anthropic.